A GitHub Actions workflow for Claude API resources that saves its lockfile with the command below can update `claude-lock.json` only if Git is already tracking it.

```bash
git commit -am "Update claude-lock.json [skip ci]"
```

A lockfile created for the first time inside the job would not be committed. So before enabling the workflow, produce the lockfile locally and commit it yourself, by doing the initial `ant apply` run on your machine.